A bookkeeping app asks Claude to match invoices against payments, which takes several lookups and several API calls. The developer wants one token allowance for the whole job, and his per-request `max_tokens` value caps only individual requests.

A task budget fits. It is an advisory token allowance on the Claude API, in beta under the `task-budgets-2026-03-13` header, for models including `claude-opus-5-5`. It covers one agentic turn, which can span many requests:

1. The first request carries the user's message.
2. Claude calls a tool and stops with `stop_reason: "tool_use"`.
3. The client runs the tool and resends the history with the tool result appended.
4. The exchange repeats until Claude stops with `stop_reason: "end_turn"`.

All of these requests draw on the same countdown. He sets `task_budget` in `output_config` to pace the whole turn and keeps `max_tokens` as the enforced ceiling on each request.